**Q: My scenario blocks line up under the same columns anyway, so I figure the dcf-model skill lets Claude drop the row of years from each block to save space. Correct?**

That row cannot be dropped. Anthropic's dcf-model skill, in the anthropics/financial-services repository, requires three structural elements in each of the Bear, Base and Bull scenario blocks. The first is a merged header row with a title such as "BEAR CASE ASSUMPTIONS". The second is a column header row showing the projection years, such as FY2025E and FY2026E. The third is the data rows holding the assumption values. The skill calls the year row mandatory, and its reason is that without the row users cannot tell which assumption value corresponds to which year.